A yoga studio's class-announcement writer runs in a container. Its startup script loads the Azure secret from a file and hands it through three functions, and the developer wonders whether that secret alone is enough once the plumbing is removed.

The Anthropic SDK's Foundry client, used to call Claude in Microsoft Foundry, reads the API key automatically from `ANTHROPIC_FOUNDRY_API_KEY` if that variable is defined, so the hand-passing can go. The key alone isn't sufficient, though. The client also requires one of these:

- A resource name, such as `example-resource`, read from `ANTHROPIC_FOUNDRY_RESOURCE`.
- A base URL, such as `https://example-resource.services.ai.azure.com/anthropic/`, read from `ANTHROPIC_FOUNDRY_BASE_URL` in every SDK except C#.

The `resource` and `base_url` parameters are mutually exclusive, so the container gets the key plus one location value. The key stays out of version control.